While reviewing a pull request to her team's `marketplace.json`, Hana notices that a colleague wrote the same folder three ways so that Claude Code would recommend the infrastructure plugin both in the folder and in its subfolders:

```json
"signals": {
  "cwd": ["infra", "infra/", "infra/**"]
}
```

The `cwd` field under a plugin's `relevance.signals` lists glob patterns that Claude Code tests against the session's working directory. Each pattern already covers the directory it names plus everything beneath it, so these three spellings do exactly the same thing. Hana asks for a single entry:

```json
"signals": {
  "cwd": ["infra"]
}
```

A session started in `infra` or in `infra/modules/network` matches that one pattern. Removing the duplicates also frees room, because `cwd` accepts at most 10 patterns of 256 characters each.